**If I destroy the five retained-data IAM roles from the EFS S3 Terraform, the transcripts and review roles stay put, right? They're a different resource.**

They are a different resource, but they go too. The seven-role Amazon S3 Terraform file for a customer-held bucket with Enterprise Frontier Safeguards (EFS) declares those two roles in `aws_iam_role.transcripts_and_review`, which depends on both the bucket policy and the five retained-data roles:

```hcl
depends_on = [aws_s3_bucket_policy.retention, aws_iam_role.anthropic]

name = "anthropic-efs-${local.role_digest}-${each.key}"
```

Here `aws_iam_role.anthropic` holds the ingest, read, maintenance, media-erasure and verify roles. Destroying those five removes the transcripts and review roles as well. The `each.key` values are `transcripts` and `review`, so the names come out as `anthropic-efs-<role_digest>-transcripts` and `anthropic-efs-<role_digest>-review`.